A data analyst opens an empty notebook to try an agent team for the first time. The `anthropic` package on his laptop was installed long ago, and he wants to match a known setup.

The Claude Cookbook multiagent recipe for Claude Managed Agents (beta), published May 3, 2026, installs version 0.121.0 or later of the Python SDK together with `python-dotenv`:

```
pip install -qU "anthropic>=0.121.0" python-dotenv
```

It then loads environment variables, picks the models and creates the client:

```python
import os
import anthropic
from dotenv import load_dotenv

load_dotenv()
BETAS = ["managed-agents-2026-04-01"]
MODEL = os.environ.get("COOKBOOK_MODEL", "claude-opus-5")
ADVISOR_MODEL = os.environ.get("COOKBOOK_ADVISOR_MODEL", "claude-opus-5")
client = anthropic.Anthropic()
```

`MODEL` is the model for the agents, and `ADVISOR_MODEL` is for the advisor, a model that the coordinating agent consults. Both default to `claude-opus-5` unless he sets the matching environment variable.